# The `settings` Block of a Claude Tag Slack Channel

The Anthropic Terraform provider, which is public beta software, represents a Slack channel set up for Claude Tag with the resource `anthropic_beta_claude_tag_slack_channel`. The channel's own configuration goes in the required `settings` block, whose six attributes are all optional: `enabled`, `environment_id`, `guest_policy`, `instructions`, `model` and `reply_mode`. This passage covers the four that determine where Claude runs, which model it uses, what it is told and how it treats guests.

**Where sessions run.** The string `environment_id` names the environment for Claude's sessions. It accepts two kinds of identifier. One starts with `env_` and refers to an active environment of the organization. The other starts with `ccpool_` and refers to a self-hosted runner pool of the organization that every member may use.

**Which model is used.** The string `model` takes either the identifier of a model or the name of a model line. In both cases the organization must be entitled to it for Claude Tag.

**What Claude is told.** The string `instructions` holds up to 8,192 characters of instructions for Claude. The count is taken after leading and trailing white space is trimmed.

**What happens around guests.** The `guest_policy` attribute governs what Claude does in a channel while a Slack guest is in it. Its nested options are `allow`, `channel_only` and `restrict`.

Null clears each of these four settings, and blank text also clears `instructions`. A cleared setting is inherited, and its old value cannot be restored. Clearing a `guest_policy` of `restrict` can let Claude answer in the channel while a Slack guest is present.